**Our async-tools loop works fine, but now we need a beta feature. Will switching to the beta client mean rewriting the wait handling?**

In the Claude Python and TypeScript SDKs, it won't. The beta types include both parts of async tools on the Messages API: the `status` field on `tool_result` blocks, which marks a slow call as running, and the wait tool (`wait_20261101`), which Claude calls when it can only wait for a result.

Two things in the program change. The request goes through `client.beta.messages.create`, with the beta header of the feature that you're adding, and the type names become their beta versions, such as `BetaMessageParam` in Python or `Anthropic.Beta.BetaMessageParam` in TypeScript. The logic that tracks running calls and answers `wait` stays the same.